**Retention period for Claude Tag sessions**, the Enterprise plan setting that deletes inactive Claude Tag sessions in Slack, can begin deleting within an hour after the period is saved. The deletion can take up to 30 additional days. Turning Claude Tag off doesn't stop it. The setting itself is stopped by selecting **Off** in its unit menu, and sessions it has already deleted can't be recovered.